**Our team plans to iterate on prompts in the Claude Console Playground, then look back through earlier versions and score them there. It keeps a history and runs evaluations, doesn't it?**

Not as of Anthropic's changelog entry announcing the rename from Workbench to Playground. That entry, titled "Workbench is now Playground," states: "Playground doesn't currently save prompt history or evaluate prompts." Both parts of your plan fell outside what the tool did at that point. The word "currently" ties the limitation to the time of the announcement. What the entry does describe is trying a model or an API feature before writing code, with each run showing the full SDK request and the API response.